**`type Matchers` in the Claude Code mod types**

`type Matchers` is the text to search for when you want the full list of assertions that `expect` supports in tests for a Claude Code mod. It appears in `claude-code/index.d.ts`, which is part of the types for your build of Claude Code. The `expect` function itself is imported from `claude-code/testing`, the test kit used by files that `claude plugin test` runs, and `toEqual` and `toHaveLength` are two examples of its assertions.